# Self-test: five async tool cases in the Claude Messages API

Two terms apply throughout. A running result is a `tool_result` with `status: "running"`, and a late result is one that follows an earlier result of the same call.

**1. A request declares the wait tool but has no running or late results. Does it use async tools?**
Yes. Having the wait tool, a running result, or a late result each qualifies a request.

**2. Which block does this 400 error blame?**

```text
messages.2.content.0: a `tool_result` can set `status: "running"`, or follow an earlier result of the same call, only when the call's tool is a custom tool that the request defines.
```

It blames the first block of the third message. Most async tool error messages open with such a path.

**3. What rule did that block break?**
Running and late results are allowed only for calls to a custom tool that the request defines. The call behind this result was to some other tool.

**4. `tools` contains a custom tool named `wait`, yet the API replies `a request with a running or late result needs an entry for the wait tool`. Why?**
A custom tool with that name doesn't count as the wait tool. Rename it, rename its earlier calls in `messages`, and then declare the wait tool in `tools`.

**5. All async calls are finished, and their running and late results remain in `messages`. Is it safe to withdraw the wait tool with a `tool_removal` block?**
No. The request fails with `must leave the wait tool available after its last message`. The requirement lasts as long as those results are in `messages`. A `tool_addition` block that defines a custom `wait` tool, replacing the wait tool, triggers the same error.